Managers at a fitness-streaming company ask a warehouse-query assistant all sorts of things, and every request carries the table notes for all departments, even when someone only asks about last quarter's revenue.

An Agent Skill avoids this through progressive disclosure, in which Claude loads only what the current task requires. The filesystem-based model of Skills makes it possible. The notes are split like this:

```
bigquery-skill/
  SKILL.md        (overview, points to reference files)
  reference/
    finance.md    (revenue metrics)
    sales.md      (pipeline data)
    product.md    (usage analytics)
```

For the revenue question, Claude reads `SKILL.md`, finds the pointer to `reference/finance.md`, and calls bash to read that one file. Both `sales.md` and `product.md` stay on the filesystem and consume zero context tokens until a request needs them.